The discover-brand skill of Tribe AI's Brand Voice plugin for Claude Cowork sets a nine-step search order to maximize coverage. Notion AI Search comes first because federation, meaning one search that returns results from connected platforms, gives it the broadest coverage. The skill then moves through Confluence, Google Drive, Box, SharePoint/OneDrive, Slack, Gong and Granola, and it finishes with Figma.